Three weeks before a Model Context Protocol (MCP) specification release, an implementer finds a flaw that stops two independent implementations from working together. He also notices a paragraph that could be phrased more neatly, and he wonders whether either can still be changed.

The release has passed hard freeze, which comes 1 month before release. From then on, the specification changes only for critical fixes. A critical fix addresses a critical security vulnerability, or a defect in correctness or interoperability that blocks the release.

The neater wording doesn't qualify. The interoperability flaw qualifies only if it blocks the release. In that case the fix follows the critical fix procedure, and more than half of the Core Maintainers must approve it in a recorded vote. Exactly half is not enough, and each fix needs its own approval.